If a Claude Enterprise organization encrypts plugin files with a customer-managed encryption key and that key becomes unavailable, some Plugins API requests fail until the key is restored. Examples are downloading a version's archive and changing which version members are served. The response status is `400`, and `error.details.error_code` holds either `cmek_key_disabled` or `cmek_key_network_blocked`, each of which points to the unavailable key.